So that Claude reaches only what a given person at an investment firm can already reach, connectors that each person signs in to operate under that person's existing permissions. A related limit covers agents, whose access is set by team and business unit and extends no further than the task requires. Both rules belong to the control called "Access follows existing permissions" in Anthropic's guide "The AI investment firm."